Musicians type a possible band name into a naming app, and Claude looks online for acts already using it. For the oddest names the app shows "Something broke, try again," because its Python code raises an exception whenever the results are falsy.

With Claude's web search tool on the Messages API, an empty `content` list in a `web_search_tool_result` block is a success: the search ran and matched nothing. A failure has a different shape, in which `content` is a single object of type `web_search_tool_result_error`. The app therefore has three cases to separate in the parsed JSON block:

```python
def describe(block):
    content = block["content"]
    if isinstance(content, dict):
        return "Lookup failed: " + content["error_code"]
    if len(content) == 0:
        return "Search finished with no matches"
    return f"{len(content)} results"
```

Only the first branch belongs in the error handler. The second deserves its own message on screen.